**I'm porting an old eval harness to the hill-climbing layout. Which parts will the report tolerate, and where is it strict?**

The adapter that reads your files into the hill-climbing report for a Claude-powered app is forgiving in two places. First, the case identifier on a `results.jsonl` row may be spelled `prompt_id`, `id` or `case_id`. Second, when `_state.json` (the loop state and report config) has no `metrics` list, the metrics are inferred from the union of all keys found in the rows' grades.

Performance keys are the strict part, since they are read by exact name. If your old harness stores response time under some other key, rename it to `latency_s` on the `results.jsonl` rows.